**Support thread: "The citations don't line up with our podcast's speaker turns"**

**Customer:** We use the Claude API citations feature so that answers point to passages in our episode transcripts. Each transcript goes in as a plain text document. We want a citation to correspond to a speaker turn, and it doesn't.

**Support:** The cause is chunking. Before Claude answers, the API divides citation-enabled documents into chunks, and a chunk is the smallest thing that can be cited. Plain text is divided by sentence, so Claude may cite one sentence or a run of consecutive sentences. For transcripts and bulleted lists that need tighter control, use a custom content document. Its blocks are not split further, so one block per turn makes the turn your smallest unit.

**Customer:** How do we get from a citation back to the right episode and turn?

**Support:** Two values do it. The document index picks the source, counting from 0 across every document in your original request. The content block range then refers to positions in the content list you sent for that document. Keep both lists in their original order.

**Customer:** We also attach show notes fetched by a retrieval (RAG) step. Should those be custom content as well?

**Support:** It depends on the precision you want. To let Claude cite individual sentences inside a retrieved chunk, give each chunk its own plain text document. To prevent extra chunking, or to define additional splits yourself, place the chunks in one or more custom content documents.